**A tutorial I'm following uses Claude Sonnet 3. It's deprecated, I know, but deprecated models still answer, don't they?**

Claude Sonnet 3 is past deprecation: it was retired. On July 21, 2025, Anthropic retired three models together, Claude 2.0, Claude 2.1, and Claude Sonnet 3. After that date all requests to these models returned an error, so the tutorial's calls will fail as written.

Replace the model in the tutorial's code with one that is still served. Anthropic's Model deprecations page is the place to check a model's status before you pick it. The same applies to any older sample that targets Claude 2.0 or Claude 2.1, since both were part of the July 21, 2025 retirement.